Five kinds of access to a Claude Design project were once distinguished in the Compliance API feed: requesting an authenticated export ("export"), reading a saved version's files with their contents ("version"), reading a single file ("file"), having the whole project's contents read or made readable ("project_data"), and opening the project ("project"). Looking through version history at names only, without contents, left no record. The value is stored in `surface` on `design_project_viewed` activities. That type is retired, so only reads from the time it was active can appear.